**Blocking or gating Artifact reads and updates in Claude Code**

To deny the Artifact tool's reads and updates in Claude Code, or to have Claude Code ask first, write a permission rule that targets them. Since version 2.1.268, a deny or ask rule on plain `WebFetch` no longer covers these operations. The rule to use is `Artifact`, with `WebFetch` scoped to the claude.ai domain as the alternative:

```
WebFetch(domain:claude.ai)
```